# The opening steps of a `modernize-verify` run, in order

This timeline follows the start of the `modernize-verify` command in the code-modernization plugin for Claude Code, which checks modernized code against its legacy version. `$system` stands for the system's name.

**First: identify what was built.** The location follows from the kind of move:

- Rewrite: every folder under `modernized/$system/`.
- Same-stack uplift: the working copy `modernized/$system-uplifted/`, with units named in `BASELINE.md`.
- Reimagine: every service under `modernized/$system-reimagined/`.

Folders that contain only test code and the files to build it, a parity harness for instance, are test tooling. They appear as not judged and stay outside the verdict.

**Second: trace the business rules (rewrite and reimagine only).** Claude runs:

```
python3 "${CLAUDE_PLUGIN_ROOT}/scripts/trace_rules.py" $system --module <module>
```

This shows which rules the tests name. Because nothing has run yet, a named rule reads "named, not run" at this point.

**Third: rebuild from clean and test.** Build output and runner caches are deleted: `target/`, `build/`, `bin/`, `obj/`, `__pycache__/`, `.pytest_cache/`, `.jqwik-database`, or the stack's clean command is used if it works offline. The full suite then runs, with `-Dmaven.test.failure.ignore=true` for Maven and, for an uplift, the command recorded in `BASELINE.md`.

**Also in the third step: the canary.** A scratch copy of the module, placed outside `modernized/` and `analysis/`, gets one important line broken, such as a threshold shifted by one. The covering tests run, and their XML or raw log goes in `analysis/$system/equivalence/canary/<module>/` for comparison with the clean run's failures.

**After the third step: trace again.** The `trace_rules.py` call is repeated with `--results <the module's result folder>` added, so that named rules can be matched to tests that ran.